**I've always assumed that reaching Claude through AWS means waiting for new API features. Does Claude Platform on AWS lag behind the Claude API?**

That assumption doesn't fit Claude Platform on AWS. Anthropic operates the service itself, so its API surface matches the first-party Claude API, meaning the one you call directly from Anthropic, with same-day parity. You may be thinking of Amazon Bedrock, a separate, partner-operated service whose release schedules vary and which carries a subset of features. One caveat applies: parity on Claude Platform on AWS has some per-feature exceptions. If your design depends on one particular feature, check that feature's platform availability before you commit to it.